**If I change how the Python SDK behaves, is my job done once the anthropic-sdk-python PR is up?**

There is one more step. The CLAUDE.md contributor guide in anthropics/anthropic-sdk-python tells contributors to port behaviour changes to the other SDKs, and to link the sibling pull requests. A sibling PR is the pull request that makes the matching change in another SDK.

So a behaviour change in the Anthropic SDK for Python comes with two tasks: make the equivalent change in the other SDKs, and add links to those PRs. The guide separately asks that pull requests call out cross-SDK divergence, meaning places where the SDKs differ from one another, along with behaviour changes and wire-level changes.